Before sending a stack of supplier invoices to Claude, a bookkeeper's script measures their size in tokens. The count fails and names one PDF. He replaces that file, runs the count again, and a different PDF is named.

Both failures are `media_processing_failed`, an HTTP 400 error code in the Claude Messages API. It means that the content of one or more images or documents is corrupt, is not the kind of file that the block takes, or cannot be rendered. The remedy is to replace or remove each block listed in `paths`, then retry.

The bad files appeared one at a time because token counting, at `POST /v1/messages/count_tokens`, stops at the first PDF that fails and then lists only that block. Another faulty PDF further along stays unreported until the earlier one is replaced or removed.